When three shifts cross midnight, a plant needs a rule for attributing work to a production day. That attribution rule is a per-site setting, and whichever convention a site uses is stated on the morning report so readers know how the day was drawn. This handling belongs to `daily-production-report`, the morning-report skill that Anthropic ships in its Claude for Manufacturing plugin.